**Artifact tool size limit in Claude Code**

The Artifact tool in Claude Code publishes pages and files, and it has a maximum size for them. Claude Code 2.1.352, released on December 17, 2026, raised that maximum so the tool could publish pages and files of up to 32 MiB. The earlier limit was 23 MiB.